**I'm new to the Grafana (self-hosted) plugin for Claude Code. What do the dashboard and data-querying tools each do?**

Four of the plugin's nine tool categories deal with this. The Dashboards tools search, summarize and patch dashboards. The Datasources tools list datasources and retrieve them. Query execution and metric exploration belong to the Prometheus tools, and the Loki tools handle log and metric analysis. Patching a dashboard changes it, so bear in mind the plugin's role requirement: the Grafana service account's Viewer role provides read access, and write operations need the Editor role.